A support-tools developer built a panel where staff see the timed jobs of an agent running on the Claude TypeScript Agent SDK. When a job is removed, the panel writes "scheduled job deleted" for everything, and staff can't tell an ordinary job from a timer the agent had set to wake itself.

The `CronDelete` tool's output makes the distinction:

```typescript
type CronDeleteOutput = {
  id: string;
  endedLoopWakeup?: true;
};
```

`id` is the ID of the deleted job, which the panel can use to drop the right row. `endedLoopWakeup` is present, with the value `true`, when the deleted job was a wakeup, such as one that the `ScheduleWakeup` tool set. Its type has no `false` value, so he tests for presence. The field requires Claude Code v2.1.321 or later, and so an SDK release with that patch number or later.